One part of the MSApps Python LSP plugin runs locally, on the computer of the person using it. The plugin's Claude marketplace listing shows two included items: a skill, `python-lsp`, for semantic intelligence on Python source such as type errors and go-to-definition, and a component labeled "Runs on your computer". That locally running component is named `python`.